Approval to offer Enterprise Frontier Safeguards (EFS) comes from Anthropic, and a company needs it before extending this beta offering to its Claude customers. The request goes to the company's Anthropic account team. Where no account team exists, the Anthropic sales team (https://claude.com/contact-sales) is the contact. One step may come earlier: if the company isn't yet approved to use EFS itself, it applies for EFS first.